An empty list of running jobs doesn't excuse a tool loop from handling a request to pause. With async tools on the Messages API, a supported model such as `claude-opus-5-6` (support starts at Claude Opus 4.8) may ask to wait in any response at all, whether or not a call has been answered with `status: "running"`. The only precondition is that `tools` contains the wait tool, type `wait_20261101`. Give the loop a handler for calls named `wait`, since answering them is always the application's responsibility.